**Q: What's the difference between `extra_usage_billing_enabled` and `extra_usage_credit_granted`? Both sound like "we got usage credits."**

A: They are separate activity types in the Claude Compliance API feed at `GET /v1/compliance/activities`. `extra_usage_billing_enabled`, returned as an `ExtraUsageBillingEnabled` object, records that usage credit billing was enabled for an organization. `extra_usage_credit_granted`, returned as an `ExtraUsageCreditGranted` object, records that a promotional usage credit grant was claimed.

Use the first to find when usage credit billing was switched on, and the second to find claims of promotional credit. Both carry an `actor` plus optional `id`, `created_at`, `organization_id` and `organization_uuid` fields, and you can select by type with the `activity_types[]` query parameter.